**`result` on `span.outcome_evaluation_end`: terminal and non-terminal verdicts**

`result` is the verdict field of the `span.outcome_evaluation_end` event, which Claude Managed Agents on Amazon Bedrock (beta) emits when an outcome evaluation cycle completes. A value of `needs_revision` means the criteria were not met and another evaluation cycle follows. The other four values, `satisfied`, `max_iterations_reached`, `failed` and `interrupted`, are terminal: no further evaluation cycles come after them.